Every month an operations analyst at a furniture retailer reports how many agent sessions were started. A session created exactly at midnight on the first keeps appearing in two reports, because her date ranges overlap at the boundary.

List Sessions (`GET /v1/sessions`) in the Claude API's Managed Agents beta offers four date-time filters on creation time, which let her choose how boundaries count:

- `created_at[gt]`: after the time, exclusive.
- `created_at[gte]`: at or after the time, inclusive.
- `created_at[lt]`: before the time, exclusive.
- `created_at[lte]`: at or before the time, inclusive.

An inclusive start with an exclusive end puts a midnight session in one month only. For March 2026:

```bash
curl -G https://api.anthropic.com/v1/sessions \
    --data-urlencode 'created_at[gte]=2026-03-01T00:00:00Z' \
    --data-urlencode 'created_at[lt]=2026-04-01T00:00:00Z' \
    -H 'anthropic-version: 2026-10-21' \
    -H 'anthropic-beta: managed-agents-2026-04-01' \
    -H "Authorization: Bearer $ANTHROPIC_API_KEY"
```